**Removing a connected service from Claude while keeping the account**

Someone who no longer wants a service such as Slack or Google Drive connected to Claude can end the connection and still keep their account with that service. The place to start is Claude's Connectors section, which shows every connected service; picking one also shows its permissions for review. From there, look on the connector's own page or open its three-dot menu and choose "Disconnect."